# Questions and answers: optional `params` fields in Claude API Message Batches (beta)

These answers concern the Messages API creation parameters placed in each request's `params` on the beta endpoint `POST /v1/messages/batches`.

**Which region processes a request that has no `inference_geo`?**
The workspace's `default_inference_geo` is used. Supplying the `inference_geo` string specifies the geographic region for inference processing on that request.

**What values does `service_tier` accept?**
There are two, `"auto"` and `"standard_only"`. The field decides between priority capacity, when it is available, and standard capacity.

**Is `"fallbacks": "default"` treated the same as a list of models?**
No. Both opt in to server-side retry when the requested model declines for policy reasons. A list names substitute models that are tried in order, while `"default"` requests the fallback configuration that the server defines for the requested model. On a model without fallback support, the list causes a 400 error. With `"default"`, the request simply runs on the requested model alone, so a declined request remains declined.

**Can the server remember a conversation so that earlier turns need not be resent?**
The beta `thread` parameter does this with a Thread, which is server-held conversation state. `{"type": "create"}` stores the state under the response's `id`. `{"type": "continue", "previous_message_id": ...}` picks up from a previous response, and only the new turn's messages are sent. Responses keep their usual shape.

**What does `stream: true` do?**
It streams the response incrementally with server-sent events, and the SDKs hand back a raw event stream. Developers using the TypeScript, Python or Ruby SDK are advised to stream with `messages.stream()`, which sets `stream` itself and gathers the events into the final message.